**Fragmented health data at the International Rescue Committee**

The International Rescue Committee (IRC) is a large nonprofit that delivers health care and humanitarian aid. It serves 16.8 million people annually through more than 2,700 health facilities in 40 countries, and Anthropic features it as a Claude Enterprise customer.

The organization depends on program data to decide when to shift a program model, where to focus outreach, and how to plan staffing and supplies. It does not, however, own most of the systems that produce the data. National ministries of health run most of the facilities that the IRC supports, so the IRC cannot control what is collected or how. Formats vary from one country to the next, and even between sites in the same region.

In much of sub-Saharan Africa, a record begins in a paper register at the facility. Some numbers reach DHIS-2, a digital health system. More often they stay on paper until IRC staff copy the aggregate figures into Excel by hand, which takes time.

Delay has a cost. Kristy Crabtree, global lead of technology for programs at the IRC, pointed out that health programs are seasonal and that windows for intervention close: "You might catch something, but it's too late to do anything about it." She put the scale at close to 2000 healthcare facilities in sub-Saharan Africa with the same problem. Anthropic's case study says that standardizing the data was never a realistic option.

The IRC therefore left the data pipeline alone and changed a single variable, visualization. In 2025 it piloted a new approach by deploying Claude Enterprise to frontline health staff and measurement specialists. One of the pilots took place in Burkina Faso, with support from an in-kind license provided by Anthropic.